**I'm writing types for my Claude API client. Does listing batches return a bare array?**

No, it returns an object that wraps the array. The response from List Message Batches (`GET /v1/messages/batches`) has four top-level fields:

- `data`: an array of `MessageBatch` objects.
- `first_id`: a string or null, holding the first ID in `data`.
- `last_id`: a string or null, holding the last ID in `data`.
- `has_more`: a boolean indicating whether more results exist in the requested page direction.

Make `first_id` and `last_id` nullable in your types, since either can be null. The batches themselves are in `data`, and the other three fields are there for pagination.